A studio executive receives a narrow brief for a new project and suspects that someone on another floor read a matching script last year, but nobody remembers which one. Jumpcut's ScriptSense, a Claude-powered screenplay analysis product, handles this by indexing all uploaded material in a centralized, searchable database. According to Anthropic's case study, this breaks down silos across large teams. When a studio or agent needs to meet a very specific content mandate, they can search across the thousands of scripts their teams have collected. The search reaches down to subgenres, settings, themes, types of characters and storylines, so the executive can look for a script by what it contains.